A Cowork task with a connected folder may refuse to start on a Mac or Linux computer and show an error that names a folder. The named folder is the one to fix: Claude Desktop has to check it and can't open it, so connected folders are kept closed meanwhile. Tasks are blocked this way where file tools run on the person's computer, which includes third-party deployments. The behavior dates from the connected folders change in Claude Desktop v6.28899.6 (2026-11-20).